Both workspaces behind a film-production call-sheet generator answer requests normally, and the developer is tempted to treat that as proof that studios are split correctly.

It proves nothing about retention, because a wrong setting doesn't return an error. For traffic separated for zero data retention (ZDR) on the Claude API, Claude Platform on AWS, or Claude Models on Google Cloud (Anthropic managed), an organization admin looks directly. The admin opens the Data retention page in the Claude Console (platform.claude.com/data-controls/retention) and, if a dropdown menu appears at the top, selects each workspace there.

The workspace for ineligible end customers must show standard (30-day) data retention. The workspace for eligible end customers must not. If the eligible studios' workspace does show standard retention, the company contacts its Anthropic account team. This check comes before eligible traffic moves.